While media is flowing from a Zoom meeting, webinar or Video SDK session, an app can take further actions on the control plane, though the flow does not require them. The partner-built Zoom plugin for Claude names three such optional actions in its RTMS lifecycle diagram, where RTMS is Zoom's WebSocket-based media streaming flow. They are `STREAM_CLOSE_REQ`, `VIDEO_SUBSCRIPTION_REQ` and `EVENT_SUBSCRIPTION`.